**We made our own association label in HubSpot. I still send `HUBSPOT_DEFINED` as the category when linking with it, correct?**

No. In the HubSpot CRM v4 associations API, the `associationCategory` field tells HubSpot which kind of association type you mean. `HUBSPOT_DEFINED` is for the built-in types, and `USER_DEFINED` is for custom labels, so your own label goes with `USER_DEFINED`.

Custom labels are managed on one path between two object types, according to the HubSpot plugin's API reference in anthropics/claude-tag-plugins:

```
POST   /crm/v4/associations/{from}/{to}/labels
PUT    /crm/v4/associations/{from}/{to}/labels
DELETE /crm/v4/associations/{from}/{to}/labels
```

`POST` creates a custom label, `PUT` renames one and `DELETE` deletes one.